Customers of a moving company type what they own into a single text box, and a Java service should ask Claude to turn that into a packing checklist. The developer has the text in a `String` and expects to build role and content objects around it first.

The Anthropic Java SDK accepts the string directly. On `MessageCreateParams.builder()`, the method `.addUserMessage("...")` adds a user turn, the message that Claude answers:

```java
var client = AnthropicOkHttpClient.fromEnv();

var params = MessageCreateParams.builder()
    .model(Model.CLAUDE_OPUS_5_6)
    .maxTokens(1000)
    .addUserMessage("Make a packing checklist for a piano, two bikes and 30 boxes of books.")
    .build();

Message message = client.messages().create(params);
```

The builder also sets the model, here `claude-opus-5-6` through its constant, and the token limit. Once `.build()` produces the parameters, `client.messages().create(params)` sends them to the Claude API and returns a `Message`, whose content blocks are read with `message.content()`.